Hesitating over a cleanup, the maintainer of a home-automation agent has a database password sitting in an old snapshot of the agent's notes. She needs it wiped, but she is still working out how it got there and fears losing the record of who wrote it and when.

Redaction in Claude Managed Agents memory stores (public beta) separates those two concerns. It acts on a memory version, the immutable snapshot created by each mutation to a stored file, and it clears exactly four fields: `content`, `content_sha256`, `content_size_bytes` and `path`. Everything else stays, including the actor and timestamps that form the audit trail.

```python
client.beta.memory_stores.memory_versions.redact(version_id, memory_store_id=store.id)
```

After this Python SDK call, the version also shows `redacted_at` and `redacted_by`. Because `path` is among the cleared fields, she notes the file's location first. Credentials should never be kept in memory stores.